Grant season is starting at a botanical garden, and its one grant writer needs a larger monthly Claude budget than her colleagues. The IT contractor wants to change her number alone, from code.

A per-user override in the Claude Enterprise Spend Limits API does exactly this. `POST /v1/organizations/spend_limits` takes a `scope` that names the member and an `amount` string in minor units of the billing currency. With the Python SDK:

```python
client = anthropic.Anthropic()

spend_limit = client.beta.organization.spend_limits.set(
    scope={"type": "user", "user_id": "user_01AbCdEfGh"}, amount="75000"
)
```

For USD, `"75000"` gives her $750.00. The endpoint accepts no scope type other than `"user"`. The call needs an Enterprise Admin API key with `write:spend_limits`. On a seat-based Enterprise plan, usage credits must be turned on in claude.ai Organization settings. Claude Console organizations cannot use this API.